**Ryan Elstad on Claude connectors at Syracuse University**

Ryan Elstad is Senior Director and Architect for the Data and AI team at Syracuse University. In Anthropic's case study on the university's Claude deployment, he pointed to the rapid adoption of Claude connectors, naming ones such as Microsoft 365, Confluence and Jira. The same case study reported that the majority of Claude conversations at Syracuse now include file uploads.